**My chat history code logs every API response as its own assistant entry. Will that pattern survive turning on resumption?**

It needs a change. With Resumable Messages (beta), several responses can belong to one assistant turn, and that turn gets exactly one `assistant` message, placed last in `messages`. However often the turn pauses, the complete blocks in each later response's `content` join that same message.

Suppose the first response completes a `thinking` block and pauses, and the second completes a `text` block and pauses. The third request carries the user message plus one `assistant` message holding both blocks.

One exception applies: if no block of the paused turn is complete yet, add nothing. Leave `messages` as it was and send it with the token in `resumption.token`.